Token counts in a Claude API response's `usage` object fall into five billing categories: uncached input, 5-minute prompt cache writes, 1-hour prompt cache writes, cache reads, and output. Each category has a rate of its own. For a task that spans several requests, price all five counts in every response and add the results across those requests. The Usage and Cost Analytics API reports the aggregate.